A bug report for a ski resort's lift status agent quotes only the text of an error and omits the number that came with it:

`Requests sent from a sandbox with restricted network access are not allowed to use this endpoint.`

The developer cannot yet tell which call failed. The agent uses Claude Managed Agents (beta, header `managed-agents-2026-04-01`), and its code calls the Claude API from a cloud sandbox with `limited` networking, where this opening sentence is paired with two status codes. With 403, the request was creating or updating a vault or vault credential. With 400, it was one of the other calls restricted with 400. Logging the status beside the message narrows the search, and whichever call it turns out to be gets moved out of the sandbox.